"Nothing moves until I say so" is a requirement some developers set for approvals in Claude Managed Agents. It can be met only by a session whose agent does nothing else until its tool calls have results. A session whose agent runs on during open calls behaves differently, because a pending approval then blocks its own call and leaves the agent free. The feature responsible for that second behavior is async tools, so keep the `async_tools` field off when a human decision must stop everything.